For agents to improve over time, Claude Managed Agents can run a process on a schedule that goes through agent sessions and memory stores, pulls out patterns, and curates the memories. Its changes reach memory in one of two ways, chosen by the developer: they are applied automatically, or they are reviewed first. Anthropic calls this process dreaming and introduced it in research preview on May 19, 2026.